**Does Anthropic use its own custom signing scheme for Inference hooks, or a published standard?**

A published one. Inference hooks, available only to Claude Enterprise organizations, have Anthropic send governed requests to your AI security server, an HTTPS service that you run and that answers allow or deny. Those requests are signed according to the Standard Webhooks specification. Verification needs three headers:

- `webhook-id` identifies the delivery.
- `webhook-timestamp` gives the time at which the request was signed.
- `webhook-signature` carries one or more signatures.

Your server uses the ID, the timestamp and the raw request body to compute the signature it expects, then looks for a match among the values in `webhook-signature`.